**What to save before redirecting to Claude**

*My callback handler has nothing to compare against. What was I supposed to keep from the start of the Sign in with Claude flow?*

Three random values, newly created by your back end for each sign-in and stored with the user's browser session:

- `state`, which you check in Step 2, when the callback arrives at your redirect URI.
- `nonce`, which you check in Step 4, while validating the ID token.
- A Proof Key for Code Exchange (PKCE) code verifier, which you send in Step 3, when you exchange the callback's code for the ID token.

Create and store all three in Step 1, before you redirect the browser to `auth.claude.com`. On the callback, read the stored `state` from that browser's own session. Sign in with Claude is in beta.